Interactive settings are where frequent updates from an agent matter most, so two habits deserve attention in such products. A turn may begin directly with a tool call, with no statement of the plan, and a long series of tool calls may pass with little written for the user. Both behaviors sometimes appear with Claude Fable 5.2 during long agentic turns.